**Skipping the tool runner: what bookkeeping falls on me once a Claude request has both the browser and the computer toolset?**

There are three jobs, and they apply to the beta toolsets in both the Python and TypeScript SDKs.

First, dispatch. Read the call's `toolset_name`, find the instance whose `toolset_name` (TypeScript: `toolsetName`) equals it, and answer through that instance's `tool_result` (TypeScript: `toolResult`).

Second, keep failure records per toolset within each turn. One shared "something failed" flag would be wrong, since a failed computer call shouldn't cause that turn's browser calls to be skipped.

Third, when you do skip a call, answer it with the skipped-call text that belongs to its toolset. The browser toolset has its own text and the computer toolset has its own.